**Configuring background sessions dispatched from Claude Code's agent view**

Setting the model, effort or permission mode for dispatched background sessions became a matter of command-line flags on May 14, 2026, with Claude Code 2.1.142. Those choices mapped to `--model`, `--effort`, `--permission-mode` and `--dangerously-skip-permissions`. Four more flags arrived with them: `--plugin-dir`, `--mcp-config`, `--settings` and `--add-dir`. All eight belonged to the `claude agents` command.